**Your own function, bash and browser use are declared differently**

Suppose an assistant built on the Claude API needs a stock lookup you wrote, the bash tool and browser use. The stock lookup is user-defined, so it needs a `name`, a `description` and an `input_schema`. Bash, like the text editor, has an Anthropic schema and is identified by a date-versioned `type`. Browser use, like computer use, is a client toolset: a single nameless entry that stands for a fixed set of member tools. All three kinds of client tool are specified in the request's top-level `tools` parameter.